A set of 20 to 50 simple tasks drawn from real failures remains a great start for agent evals, says Anthropic, reaffirming guidance from "Demystifying evals for AI agents." The difficulty is that production agents grew more complex as models improved, and their test cases did too. Strong cases depend on realistic data that teams often lack, and hand-labeling falls to an operations team that also has a business to run, so the labeling is put off and evaluation waits. Anthropic sets this out in "Don't let infrastructure slow down your agent build."